When a connector's tools get new names, the question is how soon Claude Desktop starts using them. For third-party deployments, the answer as of 2026-12-04 was usually with the next message that you send, though not in every case. The behavior came from a change to connector calls in v18.35363.2.